# Design note: the decision points in Claude apps gateway sign-in for the Claude Code VS Code extension

A Claude apps gateway is a gateway that an organization runs to provide Claude. Signing in to one from the chat panel of the Claude Code VS Code extension (Claude Code v2.1.316 or later, with the gateway URL set on the computer) asks the user to make two comparisons before signing in with a work account.

**First comparison: extension against administrator.** The user is shown the gateway URL and possibly a certificate fingerprint. The reference for both is what the administrator published. Each value has its own confirmation: **Sign in** approves the URL, and **Yes, trust this gateway** approves the fingerprint. One mismatch is enough to stop, and the way to stop is **Cancel sign-in**.

**Second comparison: browser against chat panel.** A page then opens in the browser with a code on it. The reference this time is the code in the chat panel. Matching codes clear the user to continue and sign in with the work account. With codes that disagree, the user closes the page.

Both failures end the same way, with the user telling the administrator what happened.

**A separate case.** A sign-in screen message ending with `managed by your organization and must be completed in the terminal.` has a different remedy that the user can apply directly. Update the extension first. If the message persists, or updating isn't wanted, install the Claude Code CLI (the command-line version of Claude Code), click **Run `claude` in terminal**, and run `/login` in that terminal.